Costs climbed at a veterinary clinic's scheduling agent after a well-meant change. The agent runs on the Claude API with prompt caching, which reuses an unchanged beginning (prefix) of the request across turns. The developer had started rewriting the `tools` list during each conversation, adding inventory tools when vaccines came up and dropping them afterwards.

That rewrite is the cause. Adding or removing tools mid-session invalidates the prompt cache, so each swap discards the prefix that had been cached.

An agent that has to pick up tools as a conversation unfolds should use tool search. Claude searches the available tool set and loads the schemas it needs, and those definitions are appended rather than swapped in for others. The existing prefix is therefore preserved, and the clinic's agent can reach its inventory tools partway through a booking without breaking the cache.